A gap in the middle of a Claude API conversation, where thinking blocks used to be, often traces to code that runs on a model switch. Such code either deletes the blocks or reconstructs the history from each model's own view. The deleted reasoning can't be recovered once the conversation comes back, and the edit breaks the preserved-thinking prefix check like any other history change. The fix is to stop removing blocks, since unreadable ones are omitted by the API itself. The pattern name for a mid-history removal is `predecessor_missing`.